**My parser takes the first text block and assumes that fields follow my schema's order. Is either habit a problem on Claude Opus 5.6?**

Both need to change. When Claude Opus 5.6 returns a JSON structured output, the response can contain more than one `text` block, and an earlier one may hold JSON that was never finished. Take the JSON from the last `text` block.

Position is also unreliable for fields. Optional fields can appear in any order, and with strict tool use (tools marked `strict: true`), every field of the tool's input can arrive in any order. Look values up by their key, so the sequence they come in makes no difference to your code.